**An IDE or service manager may not share your shell's `PATH`**

Programs started from an IDE or by a service manager often get a `PATH` that differs from the one in your shell. For a Python Claude Agent SDK application that relies on `PATH` to locate the `claude` executable, that difference can end in a `CLINotFoundError` even though Claude Code is installed. Test from the environment where the application really runs, and confirm that this command succeeds there:

```
claude --version
```